An online plant shop lets its support agent issue refunds through a function in the shop's own backend, and a staff member signs off on each one. After adding the approval step, the developer notices that approved refunds never happen and the agent keeps waiting.

Approval is only the first of two steps in Claude Managed Agents (beta). A custom tool runs in your system. When its `agent.custom_tool_use` event has `evaluated_permission` set to `ask`, it takes the same `user.tool_confirmation` as other tool calls. After allowing it, you run the tool and return a `user.custom_tool_result`. In Python, with `call_tool` as your own function:

```python
client.beta.sessions.events.send(
    session.id,
    events=[{"type": "user.tool_confirmation", "tool_use_id": event.id, "result": "allow"}],
)
client.beta.sessions.events.send(
    session.id,
    events=[
        {
            "type": "user.custom_tool_result",
            "custom_tool_use_id": event.id,
            "content": [{"type": "text", "text": call_tool(event.name, event.input)}],
        },
    ],
)
```